Rosa runs a small furniture workshop and spends the first hour of most days hopping between her bookkeeping software, her payment account, her customer list and her email, because no single screen answers her questions. The Claude for Small Business plugin fits this problem. Once it is installed and set up in Claude, a short prompt can run a multi-step workflow across accounting, payments, CRM and inbox tools.

The plugin works through skills, which are sets of instructions that Claude follows for a job. They include /monday-brief for a one-page weekly overview, /close-month for reconciling the books, /plan-payroll for a 30-day cash forecast with invoice reminders, and /invoice-chase. Rosa can type a request in ordinary words, such as "Close out March for me," followed by the tools to compare, and that prompt starts the /close-month skill.